**Restoring a pip mirror address that was cleared**

Olu, a platform engineer at a drug discovery startup, learns that a teammate cleared the address of the internal Python package server from the Claude Science settings. Nobody wrote the old address down.

He can recover it from the Compliance API. `GET /v1/compliance/activities` returns `ClaudeOrganizationSettingsUpdated` activities, and in their `updates` array the type `claude_science_package_mirror_pip_index_changed` records a change to the Claude Science package mirror for the Python (pip) package index.

```json
{
  "type": "claude_science_package_mirror_pip_index_changed",
  "previous_value": "https://packages.example.com/simple",
  "current_value": null
}
```

The string values are the HTTPS URL of the organization's pip index mirror, and null means no mirror is set. Here `current_value` confirms that the mirror was removed, while `previous_value` gives Olu the URL that had been saved. The conda mirror has its own type, `claude_science_package_mirror_conda_channel_changed`.